Mateo is putting a pet-food store's assistant into a messaging channel that shows nothing but plain text. Product cards and clickable suggestions cannot appear there, so his first instinct is to delete the tools that produce them.

Under `/scaffold-commerce-agent`, the scaffolding command of the commerce-builder plugin in the anthropics/commerce-agents repository, those tools remain. They are the presentation tools, whose payloads a graphical app renders as cards. A surface that cannot render components keeps them and formats each payload as text.

The rule includes `present_suggestions`, which a graphical app shows as chips on the composer. In Mateo's channel, the suggestions are written out as text like every other payload. His work is therefore a text format for each payload, with the tool list left intact. The plugin's commerce-ui-tools skill is the one that covers the presentation tools.